Having just installed Claude's browser extension, Hollis, a retired teacher who edits a community newsletter, opens the panel beside a web page and stares at the empty chat box. He has heard it can help, but he has no idea what to ask.

Claude in Chrome offers contextual suggestions for this moment. These are prompt suggestions and helpful tips based on the website being visited, and they give a starting point with Claude. Because they depend on the site, Hollis can go to the page he actually works on, click the Claude icon in the Chrome toolbar to open the side panel, and look at what is suggested there before composing a request of his own. The extension works in Google Chrome on paid plans: Pro, Max, Ultra, Team, and Enterprise.